A reviewer at a real-estate agency checks the listing pages that the company's generator produces with Claude Opus 4.8. She wants a quick way to tell whether a page followed the agent's brief or fell back on the model's own taste.

Claude Opus 4.8 has strong design instincts and a consistent house style, so its default is easy to recognize. The background is warm cream or off-white, at about `#F4F1EA`, and the accent color is terracotta or amber. Display text is set in a serif face such as Georgia, Fraunces or Playfair, with individual words picked out in italics as accents. A page that shows this combination when the brief asked for something else is likely running on the default. The developer can move Claude Opus 4.8 off it with a concrete spec, or by having it propose visual directions before building.